**Who is responsible for running a custom tool in Managed Agents: my backend or the session?**

Your backend. A custom tool, declared on the agent with `"type": "custom"`, is executed by the client once the agent's call is allowed. This holds for Claude Managed Agents under the `managed-agents-2026-04-01` beta.

Approval does not shift that responsibility. If an `agent.custom_tool_use` event arrives with `"evaluated_permission": "ask"`, it is paused, and answering it with a `user.tool_confirmation` whose `result` is `allow` grants permission only. The work remains yours: execute the tool, then send a `user.custom_tool_result` event carrying the output to `POST /v1/sessions/$SESSION_ID/events`. For a linter tool, that means your code lints the file and reports text such as "No linting errors found."